**Rejections per tool in Claude Code: which tools does the analytics endpoint cover, and under what keys?**

Four tools, all under `tool_actions` in each Claude Code Analytics API record: Edit (`edit_tool`), MultiEdit (`multi_edit_tool`), Write (`write_tool`) and NotebookEdit (`notebook_edit_tool`). Each key holds two counts: the proposals that the user `accepted` and the proposals that the user `rejected`.

```json
"tool_actions": {
  "edit_tool": {"accepted": 45, "rejected": 5},
  "multi_edit_tool": {"accepted": 12, "rejected": 2},
  "write_tool": {"accepted": 8, "rejected": 1},
  "notebook_edit_tool": {"accepted": 3, "rejected": 0}
}
```

Edit and MultiEdit are counted separately. To get a rejection rate, divide `rejected` by the sum of both counts; for Edit above, that is 5 of 50 proposals, or 10%.